**Q: Prompt's finalized in the Anthropic Console. How do I get it into my app?**

Click "Get Code." Once you have finalized your prompt in the Anthropic Console, that option gives you an API call that Anthropic describes as production-ready and able to be deployed immediately. In Anthropic's post on the upgraded Console, this step follows the tools for working on the prompt itself: writing it in the Workbench (an interactive environment for testing API calls), generating it automatically, evaluating the model's responses, and improving it.